When is a copy of the lead the right agent to spawn? A Claude Managed Agents (beta) lead with `{"type": "self"}` on its roster can answer that in a sentence about itself, just as each specialist states its job, its expected inputs and its report. Both kinds of text go in the `description` argument of `client.beta.agents.create`. Compare the two in the Python SDK:

```python
# lead
description="Plans and makes code changes and integrates specialist reports. A copy can be spawned to own one independent change.",
# specialist
description="Writes and runs tests. Give it the module path, the behavior to pin down, and the test command; it adds test files, runs them, and reports results with output.",
```